**Pairing session: tuning a ticket-tagging batch**

Priya and Tomas are looking at a job that tags support tickets with Claude through the Message Batches API, which takes many Messages API requests and processes them asynchronously.

**Tomas:** Every request starts with the same long list of tag definitions. Only the ticket text changes.

**Priya:** Then the list is a prompt prefix that the whole batch has in common, and prompt caching suits it. Caching a shared prefix cuts cost and latency, and it can be used inside batches.

**Tomas:** So every request after the first hits the cache?

**Priya:** Don't count on that. Batch requests may run concurrently and in any order, so cache hits are best-effort.

**Tomas:** This morning's batch went out without caching and is still running. I'll delete it and resubmit.

**Priya:** A batch in progress can't be deleted directly. Cancel it, allow for the cancellation not being instant, and only then send `DELETE /v1/messages/batches/{batch_id}`. After that, submit the new version as a fresh batch.

**Tomas:** The README has a table of endpoints and their data terms. What goes in this row?

**Priya:** The endpoint is `/v1/messages/batches`. Next to it write: not eligible for zero data retention, not eligible for HIPAA, 29-day retention.

**Tomas:** Why is zero data retention ruled out?

**Priya:** Because the work is asynchronous. The server has to store a batch's data while it waits to be processed and collected, and it keeps that data for up to 29 days. That required storage is the reason the endpoint is excluded.

**Tomas:** One more line for the README: each request carries the ticket number as its `custom_id`, since results can come back in a different order.